To have a Claude Code cloud session run your team's hooks and follow your team's `deny` and `ask` permission rules, commit them in the repo's `.claude/settings.json`. The session honors them when it was launched with a single repository and no other repository has been added afterward. Four kinds of session are exceptions: Claude Tag sessions, cloud threads in a project, PR Steward sessions and Approvals classifier runs. The last three are the session types that load a reduced portion of the repository's configuration.